**How should I forward outside messages to my agent?**

*Hi all! My app gets messages from outside parties mid-task, and I forward each one to Claude as its own `user` message. We use async tools on the Claude API. Is that fine?*

Change two things. First, have your code say where the relayed text came from, for instance that it's a message from an outside sender. Second, stop sending it as a standalone `user` message.

The concern is that async calls stay running while the conversation continues, and outside text appearing in a `user` message during that window is sometimes taken as the running call's result. A forwarded note claiming an approval could be read that way. Alongside these changes, keep deploys, refunds and payments gated by approval records in your own code.